At a board-game publisher, several developers build Claude features. The studio head wants Claude to read pages only from the publisher's own rules site, or possibly no web pages at all, without reviewing every repository.

An organization admin can set this on the **Capabilities** page of the Claude Console, which gained web fetch controls on October 20, 2026. Web fetch is the tool Claude uses to retrieve a URL. With web fetch on, the admin can set allowed or blocked domains, such as allowing only the rules site. The admin can also turn web fetch off for the organization.

Turning it off shows up in two ways. A Messages API request that includes the web fetch tool fails with a 400 error, so developers should remove the tool from their requests first. In a Claude Managed Agents session, `web_fetch` calls return an error result to the agent instead.